**`file.content` in an Inference hooks file frame**

`content` is the object in a file frame that holds the uploaded file or says why it isn't sent. File frames go to an AI security server under Inference hooks, available to Claude Enterprise organizations, with file checks in beta. When `type` is `base64`, `data` holds the whole file as the upload route received it, in padded base64 (RFC 4648 section 4). When `type` is `not_sent`, `reason` is `not_supported` (the upload route doesn't send content), `not_enabled` (the organization hasn't turned content on), or `null` if neither fits.

```json
"content": { "type": "not_sent", "reason": "not_enabled" }
```